Access in both AWS and Claude should be confirmed ahead of a customer-managed encryption key (CMEK) setup on AWS KMS. In AWS, any IP restriction on KMS must let Anthropic's outbound IP addresses through, and the key's creator must hold `kms:CreateKey` and `kms:PutKeyPolicy`. In Claude, the answer varies by product: Claude Enterprise calls for an Owner or Primary Owner, while Claude Platform calls for an Organization Admin.